Cross-account replay is the one situation in which the account rule for Claude Haiku 5.5 thinking blocks comes into play. These `thinking` blocks function only in the producing account or one linked to it. Applications that never send stored conversations through a different account are unaffected. Those that do store conversations and replay them elsewhere should route each conversation back through the account that produced it.